**Q: I've used CEL for years, so I plan to write every Workload Identity Federation rule for Claude as a `condition` and skip the other matchers. Any downside?**

There is a security cost to getting one wrong. In a federation rule, a Common Expression Language (CEL) condition is a security boundary. If the expression comes out `true` for more inputs than you meant, the rule grants broader access than you meant.

The recommended order is the reverse of your plan: prefer the static matchers, `subject_prefix`, `audience` and `claims`, whenever they can state the constraint. Requiring one exact top-level string claim, for example, needs only `claims`. Save `condition` for what the static matchers can't express, such as nested, numeric or boolean claims, lists and maps.